A 400 error after a Claude model switch has two possible sources related to thinking. One is a thinking type in the request that the new model doesn't accept. The other is a failed prefix check on a model with preserved thinking, which occurs when the system prompt, tools or earlier messages ahead of a thinking block changed. A thinking block (earlier reasoning) that the new model simply can't read is never the cause; the Claude API drops it.